`CLAUDE_CODE_DISABLE_EXPERIMENTAL_BETAS` is an environment variable that disables pre-release capabilities in Claude Code, and setting it to `1` is the fallback for the 400 error `Extra inputs are not permitted`. That error appears when an endpoint rejects a request field, such as the beta-only `context_management`. The variable has to be set before Claude Code is launched:

```bash
export CLAUDE_CODE_DISABLE_EXPERIMENTAL_BETAS=1
```

The other fixes are updating Claude Code and, if a gateway drops the `anthropic-beta` header, configuring it to forward the header.